# Questions and answers: wording a gateway's spend limit message for Claude Desktop

An LLM gateway that blocks a user at a spend limit returns HTTP `402` with its text in the `error.message` field of the error body, and Claude Desktop shows that text on a **Billing issue** card.

**What should the message say?**
It should be short and state who can raise the limit. An example is "You reached your monthly spend limit of $500. Ask your manager for an increase."

**Can it include a link or an email address?**
Neither would be clickable, because the card displays plain text. A clickable HTTPS link belongs in `linkUrl` on the `banner`, the notice that runs across the top of the app window.

**Why did the app show different text from ours?**
One possible reason is the wording. Claude Desktop searches errors for known phrases and can put its own card or text in place of yours. Avoid phrases such as these:

- "usage limit"
- "hit your limit"
- "hit your monthly limit"
- "out of usage"
- "budget exceeded"
- "credit balance is too low"

**The wording is clean, so why is the message still missing?**
Check the status code. With `429`, `401`, `403` or `400` instead of `402`, users can get a general error or a card about an unrelated problem, and the card in the Code tab can hide or drop your message.

**What do those codes look like in the Code tab?**
A `401` or `403` produces a card about credentials, sign-in, or permissions. A `400` generally produces **Invalid request**.